**Before I build on Anthropic SDK middleware: is it beta anywhere? We may deploy on Microsoft Foundry or Google Cloud later.**

Middleware, the Anthropic SDK hook that runs your code before a request is sent and after the response is received, is stable on both of those, and on the other platforms in this list:

- Claude API
- Amazon Bedrock
- Amazon Bedrock (bedrock-runtime)
- Claude Platform on AWS
- Claude Models on Google Cloud (Anthropic managed)
- Claude Models on Google Cloud (Google managed)
- Microsoft Foundry

On Google Cloud, the status is the same whether the offering is managed by Anthropic or by Google. On Amazon Bedrock, the stable status includes bedrock-runtime.